**Writing the error message that Claude reads**

If a custom tool in the Claude Agent SDK fails, you may prefer that Claude read a message you wrote, not the raw exception. Have the handler, the async function behind the tool, put your own explanation in the `content` array and mark the result as a failure that Claude can respond to. The marker is `isError: true`, as in this TypeScript result.

```typescript
const failure = {
  content: [{ type: "text", text: "The weather service did not respond." }],
  isError: true
};
```